PKCE (Proof Key for Code Exchange) prevents authorization code interception attacks without requiring a client secret, as stated in the PKCE guide of the partner-built Zoom plugin in anthropics/knowledge-work-plugins. An authorization code is the value the OAuth server returns after a user authorizes an app, and the app exchanges it for tokens. Because no client secret is needed, the protection applies to public clients such as mobile apps, which cannot store one securely.